A finance student preparing for an internship interview is asked how bankers figure out who might purchase a company that is for sale. She realizes she has no idea how big the search is or how it is done.

The task is called buyer sourcing, and Anthropic's case study on the investment bank OffDeal describes it. The goal is to find the right 300 to 400 potential acquirers out of millions of companies and tens of thousands of private equity firms. An experienced banker typically uses roughly 10 different approaches. These range from checking past deal activity to scanning company websites for active acquisition mandates and current portfolio investments. The banker works across all the approaches simultaneously, using findings from one to refine another. OffDeal encoded that expertise into a skill for its Claude-based agent.